The cold-start-interview skill in the employment-legal plugin (Anthropic's claude-for-legal repository) is the plugin's setup routine, and it draws a firm line between two states of a connector. One that is listed in `.mcp.json` is merely "available". One that is actually responding is "connected". The skill instructs Claude to test where it can by calling a simple MCP tool, such as a list or a search, and to report ✓ only when that call succeeds. Configuration alone never earns the mark, since, in the skill's words, confusing the two "destroys trust."